A rule-out, a monitoring order and a prophylaxis indication all get the same coding: "Rule out PE.", "Monitor for GI bleed." and "for DVT prophylaxis" stay `present` on the presence axis and `patient` on the experiencer axis, while temporality alone changes to `hypothetical`. By contrast, "History of DVT in 2018." changes temporality to `historical`, again leaving the other two axes at default. These worked examples appear in the assertion-classes reference of Anthropic's clinical-note-extract skill, in the anthropics/healthcare repository.